`stream.Next()`, `stream.Current()` and `stream.Close()` are the methods for reading and closing the stream that `client.Messages.NewStreaming` returns in the Anthropic Go SDK for the Claude API. `Next()` serves as the condition of a `for` loop, and `Current()` gives the event for that pass. `Close()` is deferred on the line right after the stream is created.

```go
stream := client.Messages.NewStreaming(ctx, params) // params: anthropic.MessageNewParams
defer stream.Close()

for stream.Next() {
    event := stream.Current()
    _ = event // handle the event here
}
```